**Four wrong assumptions about async tools availability**

An async tool call on the Messages API is one that your application first answers as still running and finishes with a later result. Each claim below about the feature sounds plausible and is false.

**"Eligible for zero data retention means eligible for HIPAA."** The two statuses are tracked separately. Async tools are eligible for zero data retention (ZDR), subject to restrictions for Covered Models and not when the conversation is on a message thread. For HIPAA they are not eligible, and the ZDR status doesn't carry over.

**"Those terms apply only once a call is reported as running."** They cover `/v1/messages` requests with `status: "running"` tool results and also those with the wait tool, which is the tool that an application declares so that Claude can pause until a result arrives. Either one brings the same terms: ZDR eligible within the limits above, and not HIPAA eligible.

**"The two Bedrock offerings have one model list."** They differ in both directions. Claude Fable 5.2, Claude Mythos 5.2, Claude Opus 5.6 and Claude Sonnet 5.6 have async tools on Amazon Bedrock (bedrock-runtime) and aren't listed for Amazon Bedrock. Claude Mythos 5 is the reverse: Amazon Bedrock lists it, and bedrock-runtime doesn't. The bedrock-runtime support is limited to InvokeModel, excludes Converse, and isn't available in AWS GovCloud.

**"Every platform has at least one model from each family."** Claude Platform on AWS lists no Claude Mythos model for async tools, and neither does Microsoft Foundry (hosted on Azure). The Azure-hosted offering also lacks Claude Fable, which makes it the single platform without that family on its list.